Inside the scripts of a construction-planning tool sits a helper function that guesses whether each attachment is text or binary and encodes the binary ones before calling the Claude API. Its author would happily delete it, but wants a way to decide the encoding personally for an unusual file.

The `ant` CLI covers both needs through `@` file references, which are quoted paths that inline a file's contents into a stdin document or a structured flag value. With a plain reference such as `data: "@./scan.pdf"`, the CLI detects the file type and converts binary files to base64 automatically.

Two other forms force a specific encoding instead of relying on detection:

- `@file://` sends the contents as plain text.
- `@data://` sends the contents as base64.

The helper can go, with the forced forms reserved for special cases.